**Clear OAuth state and disconnect (MCP Inspector web client)**

**Clear OAuth state and disconnect** is an action offered by the Connection Info panel of the MCP Inspector web client. It applies to the active MCP (Model Context Protocol) server, clearing that server's OAuth state and ending the connection. The web client asks for confirmation first. Clearing also revokes the grant at the authorization server unless the server's **Revoke tokens on clear** setting has been turned off.